The `config-guide` skill of the claude-tag-troubleshoot plugin advises keeping @Claude's custom instructions, the free text appended to Claude's system prompt, scoped to where they belong. Universal conventions go at the org level, and channel-specific context goes at the channel level. The skill also says "Don't duplicate", and its reason is inheritance: a channel automatically receives the org's text, so repeating that text at the channel level just bloats the prompt.